Dmitri is writing unit tests for a help-desk tool that discards an agent's saved memories. He doesn't want the tests to destroy anything real, so he plans to fake the server's success reply and needs to know what it looks like.

The tool calls the Claude API's beta Delete a Memory Store endpoint, `DELETE /v1/memory_stores/{memory_store_id}`. A successful call returns status 200 and a JSON body of this shape:

```json
{
  "id": "id",
  "memory_store_id": "memory_store_id",
  "type": "memory_store_deleted"
}
```

In a real reply, `memory_store_id` contains the deleted store's `memstore_...` identifier, `id` contains the same identifier but is deprecated, and `type` is `"memory_store_deleted"`. His assertions should check `memory_store_id` and `type`. A fake reply suits these tests well, since a real deletion removes all the store's memories and memory versions and can't be undone.